The settings screen of a crossword-construction tool lets puzzle editors pick which Claude model suggests their clues. The backend runs on Amazon Bedrock, and its maintainer is writing the lookup that decides where each model's requests get sent.

Four entries in that lookup have a single answer. Bedrock serves Claude Fable 5.2, Claude Mythos 5.2, Claude Opus 5.6 and Claude Sonnet 5.6 only through the `bedrock-runtime` endpoint, so all four should be routed there.

Two of the entries deserve a comment in the code. For Opus 5.6 and Sonnet 5.6, the restriction holds unless Anthropic's docs add Mantle, which makes those rows worth rechecking against the docs later. That proviso is stated only for those two models, not for Fable 5.2 or Mythos 5.2. Routing also affects features: the documentation page for `bedrock-runtime` lists what that endpoint lacks.